The crash and hang investigation for Claude for M365 follows a fixed order of records:

1. The user's report and transcript
2. Reliability Monitor
3. Event Viewer
4. Windows Error Reporting files
5. The Office Telemetry Log
6. The OpenTelemetry collector

Reliability Monitor, Event Viewer, and Windows Error Reporting are Windows records, and the Telemetry Log is an Office record. Those Windows and Office records exist on Windows only. The time of the problem, taken from the user's report, guides the search through the rest.